# Briefing: what the openshell-policy Docker setup adds to a machine

**Subject.** The openshell-policy quickstart in Anthropic's claude-quickstarts repository is a reference implementation for proving that Claude Managed Agents sandboxes on NVIDIA OpenShell stay inside a signed limit on network access. Where OpenShell's host binaries cannot run, it offers a Docker setup with two containers: the OpenShell gateway and an ops container that runs the tooling.

**Packages.** The ops container is built with:

```sh
make ops-image
```

The build uses hash-locked packages. A team with a package mirror names it through `PIP_CONF`, and setting `PUBLIC_INDEX=1` permits PyPI.

**Coexistence.** The containerized gateway does not need a Docker engine to itself. Because its ports, compose project and sandbox label are its own, another OpenShell gateway can run on the same engine at the same time.

**Privileges.** Processes in the ops container run as root. The setting `protect_signers: true` refuses that, and the container is for a laptop rather than production.

**Licensing.** The directory carries the same MIT license as the rest of claude-quickstarts, but the NVIDIA OpenShell material in it stays under the Apache License 2.0, and the `NOTICE` file covers it. Two Apache-2.0 items in the directory are OpenShell's protocol files in `third_party/openshell/proto/`, from which the gRPC client is generated, and OpenShell's policy advisor guide (`openshell-skills/`) in the sandbox image, which tells the agent how to propose a rule.